An event-planning product should hand organizers a ready slide deck, and its Go developer cannot find where a request declares that capability, having looked through the tool list. Agent Skills, such as Anthropic's `pptx` skill, are loaded on the Claude Messages API through the `Container` field. In the Anthropic Go SDK, build a `[]anthropic.SkillParams`, place it in `anthropic.ContainerParams` as `Skills`, and wrap that in the `OfContainers` variant of the container union. This is non-beta. `Tools` still needs a code execution tool.

```go
skills := []anthropic.SkillParams{
    {Type: anthropic.SkillParamsTypeAnthropic, SkillID: "pptx", Version: anthropic.String("latest")},
}
response, err := client.Messages.New(ctx, anthropic.MessageNewParams{
    Model:     "claude-opus-5-6",
    MaxTokens: 16000,
    Container: anthropic.MessageCreateParamsContainerUnion{
        OfContainers: &anthropic.ContainerParams{Skills: skills},
    },
    Tools: []anthropic.ToolUnionParam{
        {OfCodeExecutionTool20260521: &anthropic.CodeExecutionTool20260521Param{}},
    },
    Messages: []anthropic.MessageParam{
        anthropic.NewUserMessage(anthropic.NewTextBlock("Create a 3-slide presentation on our venue options")),
    },
})
```